**Q: I dislike leaving a permanent admin secret on the box that scrapes our Claude spend. Is there a way to avoid a static key altogether?**

For a Claude Console organization, yes. Set up a Workload Identity Federation rule with the `org:admin` scope, and the service receives short-lived tokens for the Usage and Cost Analytics API (beta), leaving no long-lived key that could leak.

Should you stay with an Admin API key, follow three practices: issue the collecting service a key of its own, keep that key in a secrets manager, and rotate it regularly. With a Console Admin API key you can make the rotation mandatory by choosing a key expiration at the moment you create the key.